On his first day porting a Zoom recording tool to Windows, a contractor starts an empty header file for the class that will receive video frames. He is unsure which files to pull in at the top.

The partner-built Zoom plugin in Anthropic's knowledge-work-plugins repository shows a complete header, `ZoomSDKRendererDelegate.h`, in its raw video capture guide for the Windows Meeting SDK. Two includes come from the Zoom SDK: `<rawdata/rawdata_renderer_interface.h>` and `<zoom_sdk_raw_data_def.h>`. The file also includes `<windows.h>` ahead of them and opens the namespace `ZOOM_SDK_NAMESPACE`, after which it refers to `IZoomSDKRendererDelegate` and `YUVRawDataI420` without a prefix. Standard headers for integers, files and console output complete the list.

```cpp
#pragma once
#include <windows.h>
#include <cstdint>
#include <rawdata/rawdata_renderer_interface.h>
#include <zoom_sdk_raw_data_def.h>
#include <fstream>
#include <iostream>

using namespace ZOOM_SDK_NAMESPACE;
```